**Quick test of a Bedrock bearer token from the terminal?**

*I have the `ant` CLI installed. How do I make it use my Amazon Bedrock token for a Claude request?*

Set `AWS_BEARER_TOKEN_BEDROCK`, which is where `ant` looks for the token. Adding `ANTHROPIC_BEDROCK_REGION` makes the latest `ant` send the request to `bedrock-runtime`:

```bash
AWS_BEARER_TOKEN_BEDROCK="your-bearer-token" \
  ANTHROPIC_BEDROCK_REGION=us-west-2 \
  ant messages create \
    --model us.anthropic.claude-opus-5-6 \
    --max-tokens 1024 \
    --message '{role: user, content: "Hello!"}'
```

Some settings override the region and can route the request elsewhere, so leave them unset: `ANTHROPIC_API_KEY`, `ANTHROPIC_AUTH_TOKEN`, an `ant` profile (`--profile` or `ANTHROPIC_PROFILE`), Workload Identity Federation variables and settings for other clouds.

Claude Opus 5.6 is a Covered Model, so meet its data retention requirement first. For models numbered 4.6 or lower, set `anthropic_version` to `bedrock-2023-05-31` in a request body on stdin.